A $10,000 document is what a single agreement could amount to before large language models, if it took 10 hours at a top firm whose partner bills $1,000 an hour. Anthropic uses that example in a customer case study to show the cost of manual contract work. The same case study reports a 10x reduction in the time to complete an agreement, from roughly 10 hours of lawyer work to about one, for lawyers using Spellbook, the legal AI product built with Claude.